For viewing the Dashboard data of a Zoom sub account, the classic OAuth scope list in the partner-built Zoom plugin for Claude shows a scope with 27 associated APIs, one fewer than the 28 under `dashboard:read:admin`. The API missing from its list is List meetings; every other Dashboard API is shared between the two. This sub-account scope is named `dashboard:master`.